**Company or organization** is the option the admin selects when creating a free account in Anthropic's Verification Portal (https://portal.anthropic.com). This step applies to companies that use Claude only through Amazon Bedrock, have no Anthropic organization, and want to offer zero data retention (ZDR) to their end customers, meaning their own customers. The account should be created before anyone requests access to the ZDR program in AWS. The same organization is where the company creates its user profiles later on.